Samir's furniture store shows strong purchase numbers in its ad accounts, but he doubts the tracking is set up right and does not want to raise budgets on bad data. Adspirer Social Ads, a paid social agent in the Claude marketplace for Meta Ads (Facebook and Instagram) and TikTok Ads, runs conversion-tracking audits for this purpose. Conversion tracking is how an ad platform records actions such as purchases. The audits cover the Meta Pixel, the Conversions API and the TikTok Pixel. The listing states the aim as knowing "the numbers are real before you act on them." Samir can ask for an audit first and decide on budget changes once the tracking has been checked.